**Where to put fetched webpages, email and uploads in a Claude API request**

Content that a tool pulls from a third-party API, a webpage, an incoming email or a user's upload belongs in the `tool_result` block that answers Claude's tool call. It should not be copied into the `system` prompt or into an ordinary user `text` block. Such sources lie beyond the developer's control and count as untrusted, since an attacker might plant instructions there to steer Claude. The name for that threat is indirect prompt injection.